**Interview script: what to ask support agents before Claude routes their tickets**

Sit with two or three agents and one team lead before writing any classification prompt for Claude. The more you learn about how people handle particular cases, the better you can work with Claude on the same task.

**Open with what routing decides today.**

1. "What determines the SLA (service level agreement) or service offering that a ticket receives?"
2. "Does routing pick the support tier, the product specialist, both, or neither?"
3. "When ten tickets arrive together, how does the team choose the order?"

**Move on to existing automation.**

4. "Which automated rules or workflows already touch a ticket?"
5. "Show me cases where those rules fail."
6. "What do you do with an edge case, or with a ticket that could go to two places?"

**Listen for factors beyond intent.** User intent, meaning what the customer is asking for, is one input among several. Agents may mention urgency, the type of customer, an SLA, or the language of the message. Any of these might change the destination or priority of a ticket, so record each one as a candidate criterion for the Claude router.

**Close with practical requests.** Ask the team lead for access to the ticketing system and for a walkthrough, because the project needs both access to it and familiarity with it. Also ask for a sample set of historical support tickets for testing. On the engineering side, install the Anthropic SDK and arrange a Claude API credential, so that work can begin once the interview notes are written up.